**The server suggests Claude, but the app has only Gemini**

Amara maintains a school district's internal assistant, which has access to Gemini models and no Claude models. A connected lesson-planning server keeps suggesting `claude-3-sonnet`, and her code refuses those requests because nothing matches.

The suggestion is a model hint in Model Context Protocol (MCP) Sampling, the feature through which servers request generations from the client's model. Hints are advisory, and a client may map them to equivalent models from a different provider. Amara's client might therefore map the `claude-3-sonnet` hint to `gemini-1.5-pro` based on similar capabilities and serve the request. Such mapping is optional, and the final model selection belongs to her client.

Sampling is deprecated as of MCP protocol version `2026-07-28`. New implementations should not adopt it, and existing implementations should migrate to integrating directly with LLM provider APIs.